**Q: How many tools come with the Bloomberg Law plugin for Claude, and is there a pattern to their names?**

The Bloomberg Law plugin's listing in the Claude marketplace names 17 tools, and every one of them begins with the same prefix, `BLAW__docket_`. The prefix has two underscores after `BLAW` and a single underscore after `docket`, a docket being a court's record of a case. The distinguishing part of each name follows that shared prefix, as in these three examples taken from the 17:

```
BLAW__docket_search
BLAW__docket_get_filing
BLAW__docket_preview_alert_creation
```